Hana's chess-coaching app on Claude Managed Agents pairs its main agent with an advisor that runs on a different model. She wants the coach to keep talking while a long engine analysis runs, and she was about to replace the advisor's model in case it blocked session creation.

She can keep it. The feature she needs is async tools, enabled by creating the session with `async_tools` set to `{"type": "enabled"}`. The API then checks whether models support async tools, but it skips the advisor's model. It checks the agent's model after any overrides, plus the model of each predefined agent that the agent lists, and an unsupported one produces a 400 with the error code `async_tools_unsupported`.

The advisor is also outside the setting itself. Async tools cover the primary thread, subagents and workflow-run threads, and do not cover the advisor's thread.